Kenji is adding sign-in to a desktop app that acts as a Model Context Protocol (MCP) client. His plan is for the app to register itself automatically with each authorization server it meets, using an OAuth mechanism he knows from earlier projects.

That mechanism is the OAuth 2.0 Dynamic Client Registration Protocol. MCP specification revision 2026-07-28 deprecated it as a client registration mechanism in favor of Client ID Metadata Documents, so Kenji should make Client ID Metadata Documents his app's way of registering.

One exception matters for him. Some authorization servers do not support Client ID Metadata Documents, and Dynamic Client Registration remains available for backwards compatibility with those servers. Where his app falls back to it, revision 2026-07-28 also required MCP clients to specify an appropriate `application_type` during registration, to avoid OpenID Connect redirect URI conflicts.